# Launch checklist: an agent sandbox that runs on one customer's token

Use this list before an agent starts calling the Claude API with a customer's OAuth access token from Linked billing, a beta feature of Claude Platform OAuth. The token can bill only the customer it belongs to.

**Environment**

- [ ] `ANTHROPIC_API_KEY` is unset in the sandbox. If it is present, the `ant` CLI sends the key and drops the token, and so does any SDK client that takes the token from `ANTHROPIC_AUTH_TOKEN`. The API then authenticates with the key, and the one-customer limit no longer applies.
- [ ] If you can't rule the key out, every request carries all three parts of the guard: the `anthropic-user-profile-id` header, `billing_policy` with `bill_to: "user_profile"`, and the `user-profiles-billing-2026-10-01` beta header. A guarded request that leaves with the key either fails or bills the customer named in the header.

**Token delivery**

- [ ] You have built a channel from your back end to the sandbox, and each new access token travels over it.
- [ ] The receiving code runs as the agent's user and writes into a `credentials` directory with mode `0700`.
- [ ] The file is `<config_dir>/credentials/<profile>.json`, and its JSON has `type` set to `"oauth_token"`, plus `access_token` and `expires_at`.
- [ ] No token is written unless more than 30 seconds remain before its `expires_at`.

**Refresh service**

- [ ] The refresh request has no `scope` parameter.
- [ ] The client assertion, the JWT from your identity provider that authenticates your app to `auth.claude.com`, is read from its file again on every refresh. A copy held from an earlier refresh isn't reused.